**Where a breakdown by product works in Claude API analytics**

Artifacts are created on four surfaces, so a product breakdown of artifact activity can show `chat`, `claude_code`, `cowork` or `chat_cowork_unified` (Cowork's features inside claude.ai chat), but not `office_agent`. That describes the Claude API's `/artifacts` analytics endpoint. A different analytics endpoint refuses any request that groups or filters by product, whether `product` is placed in `group_by[]` or in `filter[]`, since it lacks that dimension. The endpoint that refuses is `/apps/chat/projects`.